**Q: CWC Makers plugin: `/maker-setup` only flashes firmware, right? I still clone the repo and install the apps myself?**

No, the firmware is just one of three jobs. In the CWC Makers plugin from the Claude marketplace, the `/maker-setup` command does all of the following for a freshly plugged-in M5Stack Cardputer-Adv, the device used as the Code-with-Claude Makers Cardputer:

1. It clones the build-with-claude repo.
2. It flashes UIFlow firmware onto the Cardputer.
3. It installs the Claude Buddy app bundle on the device.

Cloning the repo and installing the Claude Buddy apps are therefore already part of `/maker-setup`, alongside the UIFlow flash.